**Avoiding a window of unintended feature access in Claude Enterprise**

Members who still hold their previous role may be able to reach a newly enabled feature for a short time, even when the admin meant to limit it to certain groups. On Claude Enterprise plans this gap opens when the feature is switched on too early. To prevent it, have custom roles and groups in place, roles attached to groups, members added, and every member moved to the Custom role. Only after all of that should the feature be turned on at the organization level.